**The `ask` branch when the session tool runner is in use**

The `ask` branch is the part of a Claude Managed Agents event loop that sends `user.tool_confirmation` for events with `evaluated_permission == "ask"`. With the Python SDK's beta session tool runner (`client.beta.sessions.events.tool_runner`), this branch must cover `agent.custom_tool_use` in addition to `agent.tool_use` and `agent.mcp_tool_use`. The loop only confirms; executing the custom tool remains the runner's job.

```python
def needs_confirmation(event):
    return (
        event.type in ("agent.tool_use", "agent.mcp_tool_use", "agent.custom_tool_use")
        and event.evaluated_permission == "ask"
    )
```